# How to manage organization spend limits with the Anthropic TypeScript SDK

Spend limits and the requests to raise them live under the beta resource `client.beta.organization.spendLimits`. In the code, `client` is an SDK client instance and `params` is the parameter object for the call.

**1. Write a limit.** Call `set`, which sends POST `/v1/organizations/spend_limits` and returns a `BetaSpendLimit`. The resource offers `set` in place of `create` or `update`.

```ts
const spendLimits = client.beta.organization.spendLimits;
const limit = await spendLimits.set({ ...params });
```

**2. Read limits back.** `retrieve(spendLimitID)` sends GET `/v1/organizations/spend_limits/{spend_limit_id}` and returns one `BetaSpendLimit`. `list({ ...params })` sends GET `/v1/organizations/spend_limits` and returns `BetaSpendLimitsPageCursor`.

**3. Remove a limit.** `delete(spendLimitID)` sends DELETE `/v1/organizations/spend_limits/{spend_limit_id}`, and the result is a `SpendLimitDeleteResponse`.

**4. Look at increase requests.** The `increaseRequests` sub-resource has `list({ ...params })`, returning `BetaSpendLimitIncreaseRequestsPageCursor`, and `retrieve(spendLimitIncreaseRequestID)`, returning `BetaSpendLimitIncreaseRequest`. Both use GET, on `/v1/organizations/spend_limit_increase_requests` and on that path followed by `/{spend_limit_increase_request_id}`. These URLs are not nested under `spend_limits`, even though the SDK methods are nested under `spendLimits`.

**5. Approve or deny a request.** Each decision is a POST to `/v1/organizations/spend_limit_increase_requests/{spend_limit_increase_request_id}` followed by `/approve` or `/deny`. The two calls return different types.

```ts
// Either approve: returns IncreaseRequestApproveResponse
await spendLimits.increaseRequests.approve(spendLimitIncreaseRequestID, { ...params });

// Or deny: returns BetaSpendLimitIncreaseRequest
await spendLimits.increaseRequests.deny(spendLimitIncreaseRequestID, { ...params });
```